`scopes_supported` is a field of an MCP server's Protected Resource Metadata document, and it does not constrain the scopes in that server's `WWW-Authenticate` challenge. In Model Context Protocol (MCP) authorization for HTTP-based transports, version 2026-07-28, the challenged scopes MAY equal `scopes_supported`, be a subset of it, be a superset of it, or form an alternative collection that is neither a strict subset nor a superset. MCP clients MUST NOT assume any particular set relationship between the two.